Teams that reach Claude through a cloud provider can still get tool arguments validated against a schema. On AWS, the options are Claude Platform on AWS, Amazon Bedrock and Amazon Bedrock (bedrock-runtime). On Google Cloud, Claude Models support it in both the Anthropic managed and Google managed forms. Microsoft Foundry and the Claude API itself complete the list of platforms for strict tool use, set with `strict: true` on a tool.